# Design note: keeping an editable history beside an append-only thread

Our agent calls the Claude Messages API with message threads, a beta enabled by the header `message-threads-2026-08-12`. The server briefly holds the conversation, and later requests add to it. Because a thread is append-only, any change to the past means a new create request, which is a request with the full `messages`, `system`, `tools` and this field:

```json
{"thread": {"type": "create"}}
```

The agent therefore keeps a local history and has one routine that builds a create request from it. Four situations shape that routine.

**Long conversations.** Old turns in a thread can't be replaced by a summary. For compaction, our code produces the summary and opens a fresh thread with it as a normal message, sending `system` and `tools` again.

**Refusals.** On `stop_reason: "refusal"` the agent abandons the thread. The new thread omits the turn that caused the refusal or phrases it differently. The SDK's thread helper behaves this way already, and our loop copies it.

**Schema failures.** The agent uses strict tools, so a response may end with `stop_reason: "schema_enforcement_failed"`, or a stream may emit an `error` event, when output never matches the schema. The API might not store such a response, whereas the SDK helper can keep it. Our loop excludes it from local history and starts a new thread right away, without first sending a continue request to see whether a 404 comes back.

**Cache breakpoints.** Once a `cache_control` breakpoint is sent on a thread, it can't be shifted or taken out. We mark message blocks ourselves, so when the routine replays history it clears the marks from earlier messages and leaves one on the final block.